Raj develops a desktop Model Context Protocol (MCP) client and wants to grey out servers that lack an extension his app uses. He planned to decide this from each server's published description, without connecting, but finds no such field.

In the initial format from SEP-2127 (created 2026-01-21), MCP Server Cards, the static documents describing remote servers, do not advertise MCP capabilities or extension support. Those describe negotiated runtime behavior, which can depend on the client, identity, configuration and deployment state. They remain available through live protocol negotiation, and the card's namespaced `_meta` is no substitute.

Raj should use the card to find the endpoint, connect, and make his decision from the negotiated result. The proposal notes that a future revision can add capability and extension fields once it defines how static claims relate to runtime variants.